**Q: Configuring our JWT verifier for Claude Tag identity tokens. Is the issuer just `https://identity.anthropic.com`? Is there a discovery URL?**

A: The issuer includes a path, so the bare host isn't the right value. An authorization server that verifies Claude Tag identity tokens must match this issuer exactly:

```text
https://identity.anthropic.com/agents
```

The OpenID Connect (OIDC) discovery document sits under that same path:

```text
https://identity.anthropic.com/agents/.well-known/openid-configuration
```

You can also copy the issuer from the **Issuer** row of the **Set your authorization server to accept these values** card in the console. A matching issuer doesn't prove the token is from your organization, since every organization's tokens come from the same issuer. Your server also has to check the token's subject or tenant.